**Q: In Anthropic's "Ship Your First Managed Agent" workshop, cart pages the on-call but nobody deployed cart. My hunch is to suspect checkout. Does the sample service map back that up?**

It does. The file `memory-seed/service-map.md` in the anthropics/cwc-workshops repository records that checkout and cart, two services in the workshop's fictional e-commerce stack, share the database `db-primary`. If either one hammers that database, the other suffers. The map says that a page (an on-call alert) on cart with no cart deploy is "very often checkout's problem", and that the reverse holds too. "Very often" is not "always", so the map's advice is to check `db-primary` metrics before blaming the paged service. The triage lesson applies to services that share a database; inventory, which has `db-inventory` to itself, is not part of this pair.